**Briefing: The Tools in WeInc's Copy Any Design Plugin**

*Product.* Copy Any Design is WeInc's plugin in the Claude marketplace. A user points it at a website they like and receives a live website of their own in that design, with their name and words in place.

*Tools.* The plugin provides ten tools, which WeInc's listing gives in alphabetical order:

```
check_domain
connect_domain
copy_design
design_from_screenshot
import_design
my_websites
publish_website
read_design
refine_design
website_details
```

Five of the names contain the word "design": `copy_design`, `design_from_screenshot`, `import_design`, `read_design` and `refine_design`. Two end in "domain", namely `check_domain` and `connect_domain`. The remaining three refer to websites: `my_websites`, `publish_website` and `website_details`.

*Inputs.* WeInc rebuilds a design for the user's business from a link to any public page, from a screenshot or from a mock-up. Work done in Claude Design is also accepted, and it is brought in from the design's shared link.

*Output and timing.* The user gets a preview link, delivered in the chat. WeInc gives two figures for the wait: under a minute in its headline description, and usually within half a minute in its fuller one. Both figures are WeInc's own claims about the plugin.